Market research in Claude for Financial Services draws on data from integrated sources to compile sector trends, competitive analysis and company comparisons. Claude can also help synthesize information from earnings calls, SEC filings and research reports. The result of that synthesis is a comprehensive view of the market being studied.